**Carrying state between slash command invocations**

When one Claude Code slash command has to leave information for the next, the recommended place is a `.local.md` file, for example `.claude/deployment-state.local.md`. Such a file should be written whole and atomically, and its format and completeness should be checked. Stale state files should be removed, and the formats in use should be documented. Together these make up the five state management best practices that the plugin-dev plugin's command-development skill lists in its advanced-workflows.md reference.